Spotting customers who are at risk of leaving, and acting in time, is part of how a marketing team keeps and grows its customers together with customer success. A team may want to run that process, improve it or set it up. For each of those cases, the Kowalah plugin in the Claude marketplace offers its `churn-reduction` skill.